# Design note: the single-shot driver for a Python Agent SDK todo tracker

**Context.** Our tool shows Claude's todo list while an Agent SDK session works through a job. The list arrives as `TaskCreate` and `TaskUpdate` tool calls. Claude Code v2.1.268 and later supply these by default only on Claude Opus 4.7, Claude Sonnet 4.6, Claude Haiku 4.5 and earlier models, so the driver opts in through `env`.

**Dependencies.** Six names come from `claude_agent_sdk`: `query` and `ClaudeAgentOptions` to run the session, `AssistantMessage` and `UserMessage` to classify what streams back, and `ToolUseBlock` and `ToolResultBlock` to find calls and their results. The stream is asynchronous, so the driver is a coroutine launched by `asyncio.run(main())`.

**Input mode.** Each job is one prompt, so a single-shot `query()` call fits. Streaming input, which sends messages to a running agent, is the alternative, and it can replace the single-shot call if jobs later need follow-up messages.

**Failure handling.** A single-shot `query()` does two things on failure: it yields an error result and afterwards raises an exception. Hitting the `max_turns` limit is one such case, and the driver sets that limit to 20. Watching the messages alone would leave the exception uncaught, so the whole `async for` loop sits inside `try`/`except Exception as error`.

```python
import asyncio

from claude_agent_sdk import (
    query, ClaudeAgentOptions, AssistantMessage,
    UserMessage, ToolUseBlock, ToolResultBlock,
)


async def main():
    options = ClaudeAgentOptions(
        max_turns=20,
        permission_mode="acceptEdits",
        env={"CLAUDE_CODE_ENABLE_TODO_TOOLS": "1"},
    )
    prompt = "Build a complete authentication system with todos"
    try:
        async for message in query(prompt=prompt, options=options):
            if isinstance(message, AssistantMessage):
                calls = [b for b in message.content if isinstance(b, ToolUseBlock)]
                print(f"{len(calls)} tool call(s)")
            if isinstance(message, UserMessage) and isinstance(message.content, list):
                results = [b for b in message.content if isinstance(b, ToolResultBlock)]
                print(f"{len(results)} tool result(s)")
    except Exception as error:
        print(f"Session ended with an error: {error}")


asyncio.run(main())
```